**Where do I compare each person's spend with their limit?**

*I've been clicking around Analytics in our Claude Enterprise account looking for members' spend limits next to what they've spent. Am I in the wrong place?*

Go to Organization settings and open the Usage page. It shows your members' spend next to their spend limits, which is the comparison you're after.

On the Usage page you'll find month-to-date spend for each member beside their spend limit status. It also shows who is blocked by a spend limit right now and who is near their limit. The Analytics dashboard is the place for organization-wide figures such as total spend and spend by model.